**Traffic through an MCP tunnel is encrypted all the way to our proxy, so could an attacker ever read the requests?**

Yes, with the right pair of stolen secrets. In MCP tunnels on Claude Platform (research preview), the proxy is the component in your network that terminates inner TLS, the encrypted connection from Anthropic's back end, and routes requests to your Model Context Protocol (MCP) servers. Someone who obtains your tunnel token **and** one of your TLS private keys could impersonate that proxy and read MCP request payloads. The attack relies on holding both items, and each should be treated as a high-value secret. Securing them is your organization's responsibility, and so is notifying Anthropic if you suspect a breach.